**When one word in the question has two meanings**

A strategy consultant asks her firm's document tool to compare what two companies invested. Some of the material comes back as dollar amounts, and some as a list about hiring and promotions. Before calling it a bug, she should look at the intermediate answers.

LlamaIndex's Python `SubQuestionQueryEngine` answers each generated sub-question separately and logs it. In the Claude Cookbook notebook "SubQuestionQueryEngine" (March 1, 2024, LLM set to Claude Opus 5.5, `claude-opus-5-5`), the sub-answers to "Compare the investments made by Uber and Lyft" read "investments" in different ways. One `uber_10k` answer listed qualitative business investments: incentives, market expansion, research and development, marketing, hiring and new products. The other three gave financial figures, including securities purchases, term deposits, Uber's $2.3 billion in acquisitions and Lyft's $267.0 million of net cash provided by investing activities. The `A:` lines in the log show which reading each answer took.